**What happens between creating and deleting?**

*Asked:* Have new Admin API key. Old one still live. Next?

*Answered:* Point your program at the new key and verify it. That's the middle step of replacing an Admin API key, the credential that manages a Claude Console or Claude Enterprise organization. Update the value your program sends in its request header:

```
Authorization: Bearer <new key>
```

A key also works in the `x-api-key` header, so change it there if that's what the program uses. Then run the program and check that its calls succeed. A `403 Forbidden` response can mean the key lacks a scope that the endpoint needs, and in that case the error message names the scopes the endpoint accepts. Leave the old key in place until the calls work; deleting it is the third and last step.